The amendment-history skill of the commercial-legal plugin, in Anthropic's claude-for-legal repository, sets four ordering rules. Chronological order is always established before any content is read. Execution dates from metadata are used when available. Without them, Claude looks for dates in the document header or recitals, such as "This Amendment, dated as of...". Finally, because amendments often reference the agreement they modify, those references are used to confirm the chain.